Running `/claude-api latency-optimize` unattended means it asks no questions, because no one is there to reply. A budget the developer named authorizes spending up to that sum and no further, and a named duration bounds the work as well. At the start it briefly states its plan, which credential variable and base URL its Claude API calls use, and what the developer will find. If no budget was named, it completes all the unbilled work and leaves the paid portion as one step ready for approval.